Shortening how long Claude keeps an Enterprise organization's data affects existing chats and projects at the moment the change is saved. Whatever lies outside the newly chosen period is removed immediately, and there is no way to recover it. This is how the Claude Enterprise plan's custom data retention controls behave whenever an Owner or Primary Owner modifies the retention settings.